`cma-clean-workspaces now` runs in the `sandbox` service of self-hosted Claude Managed Agents on Docker Compose. It removes the volumes of sessions that are archived or past the idle limit, and their files are gone permanently. Prepare by copying needed files from finished sessions and from those beyond the idle limit, then archive finished sessions with your API client. Export `COMPOSE_PROJECT_NAME` if your project name is custom, and run this where `docker-compose.yml` is:

```bash
docker compose exec sandbox cma-clean-workspaces now
```